Losing minutes of test progress to a momentary overload is a risk for any agent that keeps slow work going between requests to the Claude Messages API. When a request fails for good, Anthropic's example Python async tool loop exits and shuts down the calls that are still `running`. To make that less likely during a short overload, the example raises the number of attempts that follow a failure. Its client retry limit is 10, compared with the Python SDK's default of 2.